**Coverage incidents in continuous integration: a case from the On-Call Kit**

A continuous integration (CI) pipeline reports green when none of the tests it runs has failed. That signal covers only the tests that executed and says nothing about tests that never ran. The On-Call Kit, published in the GitHub repository anthropics/oncall-kit, illustrates this blind spot with an invented incident thread, `test-fixtures/corpus/threads/INC-2005.md`. The file's heading marks it "FICTIONAL — test fixture", and its engineers, dates and figures are made up.

In the scenario, a change to a skip filter (the rule that decides which tests are left out of a run) matched more tests than intended. Some tests stopped running, yet every pipeline kept passing. The problem surfaced by accident: an engineer, Jordan Lee in the fiction, had broken a test on purpose and saw the pull request come back green because that test never executed. A second character, Priya Shah, checked executed-test counts, found a 9% drop three days earlier, traced it to the skip-filter change, and reverted it. Once the revert merged, the count recovered.

Shah describes the event as a coverage gap rather than a failure, and the thread closes with a one-line lesson: "a green pipeline with a shrinking executed-test set is a coverage incident, not a quiet day." The executed-test set here means the tests that actually ran, as opposed to those that exist in the codebase.